An architect planning to retire an old inventory service wants to know which machines exist, which services are running, what depends on the one he plans to remove, and whether anyone has built charts around it. His organization keeps all of this in Datadog.

The Datadog connector for Claude lists four search tools that match these questions. `search_datadog_hosts` is for hosts, the machines that run software. `search_datadog_services` is for services. `search_datadog_service_dependencies` is for service dependencies, the links between services that rely on one another. `search_datadog_dashboards` is for dashboards. The connector is on Claude's marketplace at claude.com and lets him investigate Datadog telemetry from Claude using natural language, so he can ask about the inventory service conversationally after adding it.